**Q: Spec sheets only tell me what the manufacturer says. Can Claude in Chrome tell me what owners think, especially about battery life?**

Yes, as a follow-up to a product comparison. Claude in Chrome can scan buyer reviews and summarize the common praise and complaints. A request might read: "The MacBook looks like the best specs, but what are people saying about it? Can you check reviews and tell me if there are any common complaints I should know about?" For battery life, Claude can also pull real-world battery tests from reviews. That check is useful because manufacturer claims are often optimistic.